The old name appears twice in one mount line, and a developer at a piano-tuning service can't tell whether to change both. He is upgrading self-hosted Claude Managed Agents from 0.15.0 on Docker Compose, and his own mount looks like this:

```yaml
volumes:
  - /srv/cma-onprem/notes:/etc/cma-onprem/notes
```

The first colon divides the line. Before it is the host path, the folder on his machine. After it is the container path. For upgrades from 0.15.0 or earlier, container paths under `/etc/cma-onprem/` become `/etc/cma-server/`, and those under `/run/cma-onprem/` become `/run/cma-server/`. The host path keeps its name; if he renames it, Docker mounts an empty directory. The corrected line in the new Compose file is:

```yaml
volumes:
  - /srv/cma-onprem/notes:/etc/cma-server/notes
```

Only the right-hand side changed.